Lucia maintains internal scripts at a publishing house. She has just renamed a Claude API key by its ID and now wants to recognize which of the strings in her team's configuration it corresponds to. She looks through the reply for the key itself.

In the example response of Update API Key, the beta Claude API endpoint `POST /v1/organizations/api_keys/{api_key_id}`, the key appears only in shortened form, in a field called `partial_key_hint`:

```json
"partial_key_hint": "sk-ant-api03-R2D...igAA"
```

The example hint shows a few leading and trailing characters with an ellipsis between them, and no field in that example holds the full key string. Lucia can compare the visible characters of the hint against her configuration entries to find the likely match.